To steer Claude Opus 5.6 toward a weather tool from the Python SDK, ask for the tool by name in the user message. The call might still not occur.

```python
strict_tools = [{**tool, "strict": True} for tool in tools]

client.messages.create(
    model="claude-opus-5-6",
    max_tokens=1024,
    tools=strict_tools,
    tool_choice={"type": "auto"},
    messages=[{
        "role": "user",
        "content": "What is the weather in Paris? Use the get_weather tool.",
    }],
)
```

Here `tools` holds custom tool definitions with schemas inside the JSON Schema limitations. This pattern takes the place of forced tool use, written as `tool_choice={"type": "tool", "name": "get_weather"}`, which returns a 400 error on Claude Opus 5.6.